One of Farid's customers withdraws the Zoom access they had granted to his webinar-planning tool, yet their credentials are still sitting in his database. Farid wants the app to notice this and clean up.

The Zoom plugin for Claude, partner-built and hosted in Anthropic's knowledge-work-plugins repository, treats this as an edge case in its guide "Building a SaaS App with Zoom OAuth Integration". The app listens on a webhook endpoint for Zoom's deauthorization event:

```javascript
app.post('/webhooks/zoom', (req, res) => {
  if (req.body.event === 'app_deauthorized') {
    const userId = req.body.payload.user_id;
    await deleteUserZoomTokens(userId);
  }
});
```

When the event is `app_deauthorized`, the handler reads `payload.user_id` to learn who revoked access and deletes that user's stored Zoom tokens. The example shows only the handler. For setting up the webhook itself, the guide directs developers like Farid to the plugin's `webhooks` skill.